A candle seller had a strong week of online orders and wants to know whether that money can cover a supplier bill due soon. The sales are real, but the cash does not arrive when the order does. For Shopify stores, the cash-flow-snapshot skill in Anthropic's small-business plugin has Claude pull orders, payouts and the payout schedule, and model the payout dates rather than the order dates. For a commerce business this is often the largest single inflow. The skill's example is a business with USD 40,000 in orders this week: a two-day payout delay gives it a very different 30-day picture than a weekly settlement cycle would. Forecasting from order dates, it warns, comes out optimistic by exactly the settlement lag, the gap between order and payout, every time.